**Which LTI platform identifier is always present**

Code that reads LTI platform events from the Compliance API feed (GET `/v1/compliance/activities`) can count on the platform's UUID in both creation and update records. The issuer URL is less dependable: a creation record (`lti_platform_created`) always includes it, while an update record (`lti_platform_updated`) may omit it or set it to null. To match an update with the platform it concerns, use the UUID in `lti_platform_id`, and treat the URL in `lti_platform_issuer` as guaranteed only on creation.